A solo developer makes a read-it-later app that summarizes articles. He downloads each page with his own script and pastes the text into the prompt, because he assumes that letting Claude retrieve pages would add a fee per page.

The web fetch tool on the Claude API has no such fee. It is available at no additional cost. What he pays is the standard token price for the fetched content that becomes part of the conversation context, at the rates of the Claude model he uses.

His cost therefore follows the amount of text retrieved, with nothing added per fetch. An average 10 kB webpage uses about 2,500 tokens. The web search tool is priced differently: it costs $10 USD per 1,000 searches on the Claude API, plus tokens.